**When an MCP server must keep webhook subscriptions through restarts**

Losing webhook subscriptions in a restart is not acceptable for every server under the Model Context Protocol Events extension (SEP-3415, Final, created 2026-10-05). How durably a server stores them is tied to the lifetimes it hands out in `refreshBefore`. Retention for the whole granted period, restarts included, is a MUST for any server that grants long TTLs or no expiry.